A schema hosted at a URL can't be pulled into a Claude structured outputs request by reference. The Claude API returns a 400 error for this:

```json
{ "$ref": "http://example.com/address.json" }
```

Copy the definition into the schema you send, place it under `$defs` or `definitions`, and point to it from each field that needs it. Both containers are supported, as is an internal `$ref`. The unsupported feature is the external `$ref`, for JSON outputs and strict tool use alike. Claude 5.5 and earlier models have some differing rules and limits.